Before any service is deployed, four checks take place in an example deployment process that Anthropic publishes for Claude Code plugin authors. The environment's readiness is verified, resource availability is checked, configurations are validated and pre-deployment tests are run. The deployment-orchestrator agent of the sample `enterprise-devops` plugin calls this stage the Validation phase and places it directly ahead of the Execution phase.